**Why a site works from your cluster but not from the cloud**

Code on a connected lab machine, server, or cluster might reach a site, perhaps over SSH or because the sandbox is off, while a cloud task using that site fails. One explanation is a Claude Science plugin update that introduced the site. The plugin gets updated, yet the added site is held until someone allows it, and that hold covers cloud code. An exception exists in the cloud too: if your network settings already name the site, cloud code may get to it before approval.